**We run two apps, and a customer is dropping one of them. Where do I click in the Claude Console so that the other keeps billing them?**

Start from the app that the customer is leaving. Open that app's **Overview** tab, find the customer under **Linked customers**, open the row menu, and choose **Unlink**. That ends the customer's Linked billing connection to that app only. Linked billing belongs to Claude Platform OAuth, which is in beta.

Stay away from **Unlink** on the User profiles page for this job, because it ends the profile's connections to all of your apps. For the app that you unlinked, new requests that bill the customer stop until you exchange the code of a new approval. A Console unlink sends no email, so tell the customer yourself.